A student writing his first Terraform module for a university lab only needs a small sample of the lab's access groups from its Anthropic organization, not the whole list. He wonders how to cap the result.

In the Anthropic Terraform provider (public beta), the `anthropic_beta_rbac_groups` data source, a block that reads RBAC (role-based access control) Groups, accepts one optional argument: `max_items`. It is a Number giving the maximum number of items to fetch.

```hcl
data "anthropic_beta_rbac_groups" "sample" {
  max_items = 5
}
```

With this setting, at most five groups are fetched into the read-only `items` list. The value 0 does not mean "fetch nothing". If `max_items` is unset or 0, all items are fetched, so when he later wants every group he can delete the line or set it to 0.